A private equity associate knows what buyers paid shareholders in several acquisitions, but each target carried different debt and cash, so the headline prices are hard to compare. In precedent transactions analysis, the initiating-coverage skill's valuation reference (equity-research plugin, Anthropic's anthropics/financial-services repository) uses the same multiples as trading comps but bases them on transaction value. That value adds assumed debt to the equity purchase price and subtracts the cash acquired. He then divides it by the target's last-twelve-months (LTM) revenue, EBITDA or EBIT:

```
Transaction Value = Equity Purchase Price + Assumed Debt - Cash Acquired

EV/Revenue (LTM) = Transaction Value / Target's LTM Revenue
EV/EBITDA (LTM) = Transaction Value / Target's LTM EBITDA
EV/EBIT (LTM) = Transaction Value / Target's LTM EBIT
```